A defense attorney types a reporting threshold from memory during setup. It differs from the figure in the policy he pasted ten minutes earlier, and he has not noticed.

The litigation-legal plugin's `cold-start-interview` skill (GitHub repository anthropics/claude-for-legal) is meant to catch this. When a user states a specific rule citation, statute number, case name, deadline, threshold, jurisdiction or registration number, and it is something Claude can sanity-check, the skill tells Claude to check it before writing it into the configuration. A conflict with Claude's understanding or with pasted material is surfaced for the user to confirm: "You said the threshold is X; my understanding is Y — can you confirm which goes in the profile? `[premise flagged — verify]`" The skill's reason is that a wrong fact written into CLAUDE.md, the practice profile file, propagates into every future output.